**Do I need to budget one more full eval run at the end of hill-climbing to get my before/after figure?**

With an ordinary train/test split, no. Hill-climbing a Claude-powered app re-runs the eval each round, so the baseline's test score and the winner's test score already exist. Put the codebase at the version that won on the test split, and headline the test-score delta between baseline and that winner. Train improvement is only supporting detail. The exception is the optional three-way split, whose held-back test slice is run at the end on baseline and winner only. Give each test score a confidence interval. If the intervals overlap, or a paired test over cases isn't significant, say so plainly and recommend not merging.